**Q: Tell me if I've got this right. In the Zoom Video SDK, things like turning on my camera or sending chat go through the main SDK object, but watching someone's video goes through that person's user object?**

Yes, that matches the task map in the Zoom plugin's Windows Video SDK guide (`anthropics/knowledge-work-plugins`). Four common tasks start at the root, `IZoomVideoSDK`: you start your camera through `IZoomVideoSDKVideoHelper`, mute a user through `IZoomVideoSDKAudioHelper`, send a chat message through `IZoomVideoSDKChatHelper`, and start a screen share through `IZoomVideoSDKShareHelper`. Two tasks start at a participant's `IZoomVideoSDKUser` instead: subscribing to video goes through `IZoomVideoSDKCanvas`, and getting raw YUV frames goes through `IZoomVideoSDKRawDataPipe`. Muting belongs to the first group even though it targets a particular user.